**Beta headers and the API listed for the advisor's header**

Beta headers are how Claude Platform opens experimental features and new model capabilities to developers ahead of their arrival in the standard API. The advisor tool, which lets an executor model consult a higher-intelligence advisor model mid-generation, is a beta feature with such a header. Its value is `advisor-tool-2026-03-01`, and the API it is listed against is the Messages API.